Vault, vault credential and memory requests get their own 403 wording when the Claude API refuses them from a `limited` Claude Managed Agents cloud sandbox (beta). The remaining restricted calls that fail with 403 share one message, and the fix for them is to run the call outside the sandbox, not to switch to `unrestricted` networking, under which anything in the sandbox can leave it. That shared message is `Access restricted by network policy. Contact IT Administrator.`